# Side by side: where Claude Managed Agents behaves differently on AWS

Claude Managed Agents on Claude Platform on AWS includes agents, environments, sessions, scheduled deployments, credential vaults, memory stores, webhooks, multiagent orchestration and self-hosted sandboxes. Sessions and self-hosted workers depart from first-party Claude Managed Agents in three respects.

| Topic | Rule on Claude Platform on AWS | What to do |
| --- | --- | --- |
| Autonomous running | Up to 6 hours with no user events, then reauthentication is required | Send any user-role event to the session |
| Memory stores | A session on a self-hosted environment can't attach one | Run the session on a cloud environment |
| Self-hosted worker credentials | Environment keys from the Claude Console don't work with the endpoint | Use AWS IAM (SigV4) or an API key generated in the AWS Console |

The three rules show up at different moments. The memory store rule applies earliest: a session that pairs a memory store with a self-hosted environment is rejected when it is created. On first-party Claude Managed Agents that pairing is allowed, since cloud and self-hosted sessions can both attach memory stores.

The credential rule matters when a worker on a self-hosted environment authenticates. A key's origin decides the outcome, so note which console issued it.

The time rule appears last. A session left to work without user events reaches the 6-hour mark and does not continue until it is reauthenticated. No particular kind of user event is demanded, as any event with the user role counts.